# Teams, Workflow States and Cycles in the Linear GraphQL API

Anthropic's claude-tag-plugins repository holds plugins that connect @claude to SaaS services. Its linear-api skill reference describes how teams work in the Linear GraphQL API, along with the states and cycles attached to them.

Teams are listed with `teams(filter, first)`. A single team is fetched with `team(id)`, which takes either a UUID or the team's key, so `team(id: "ENG")` is a valid lookup. The mutations `teamCreate(input)`, `teamUpdate(id, input)` and `teamDelete(id)` manage teams.

A team's settings are `id`, `key`, `name`, `description`, `icon`, `color`, `visibility`, `cyclesEnabled`, `defaultIssueState` and `triageEnabled`. The `private` field is deprecated, and `visibility` replaces it. Membership comes from `members` and `memberships`, while `labels` returns labels scoped to the team.

Workflow states are the stages, such as "In Progress" or "Done", that an issue is moved to. Every state has a `type`, which is one of `backlog`, `unstarted`, `started`, `completed`, `canceled`, `triage` or `duplicate`. A new state is added with `workflowStateCreate(input: {teamId, name, type, color, position})`, and existing ones are handled by `workflowStateUpdate(id, input)` and `workflowStateArchive(id)`.

Cycles are periods with `startsAt` and `endsAt` dates. The running one is `activeCycle`, and a team's list is `cycles(filter, first)`. No `currentCycle` or `previousCycle` field exists. Linear usually creates cycles automatically, although `cycleCreate(input: {teamId, startsAt, endsAt, name})` can make one and `cycleUpdate(id, input)` can rename it or edit its dates.

```graphql
{
  team(id: "ENG") {
    id key name visibility cyclesEnabled
    states { nodes { id name type color position } }
    activeCycle { number startsAt endsAt progress }
  }
}
```